Claude for Google Workspace, Anthropic's beta add-on for Docs, Sheets and Slides, has a sidebar that can take in material beyond the open file. Connectors pull context from the user's other tools into that sidebar. A user can also drop a PDF, CSV or Office file into it, and Claude reads that reference file alongside the open file.